**Q: Raw recording has started in my Zoom Meeting SDK bot. How do I get the audio and video into my code?**

You subscribe to each stream with a delegate, an object of yours that receives the raw data. The Zoom plugin's meeting-bots guide does this right after `StartRawRecording()` succeeds:

```cpp
GetAudioRawdataHelper()->subscribe(new AudioRawDataDelegate(), true);

IZoomSDKRenderer* renderer = nullptr;
createRenderer(&renderer, new VideoRawDataDelegate());
renderer->setRawDataResolution(ZoomSDKResolution_720P);
renderer->subscribe(activeSpeakerUserId, RAW_DATA_TYPE_VIDEO);
```

Audio takes one call through the raw data helper. Video takes three: `createRenderer` fills in an `IZoomSDKRenderer`, `setRawDataResolution` sets 720p, and `subscribe` attaches the renderer to a user's video, which in this example is the active speaker's.